Anglers use a fishing-trip app that shows a status line such as "Checking conditions for…" while Claude calls a `get_weather` tool. With streaming turned on, the line sometimes displays scraps like a brace, a quotation mark and half a city name.

The Claude Messages API does not stream a tool call's input as a finished object. The `content_block_delta` events of a `tool_use` block have the delta type `input_json_delta`, and every `partial_json` value is just a piece of a JSON string:

```json
{"type": "content_block_delta","index": 1,"delta": {"type": "input_json_delta","partial_json": "{\"location\": \"San Fra"}}
```

Unescaped, that piece reads `{"location": "San Fra`, which is not valid JSON alone. The app should join the block's fragments in order, wait for `content_block_stop`, and parse the joined string. Only then is the location ready for the status line and the lookup.